Most services at Priya's agency ship on a shared Node base image, so she reused it when packaging the server her developers will sign in to from Claude Code. The image builds, but the container stops on startup with `requires the native binary`.

That message comes from Claude apps gateway. It exits at boot with this text when it is running under Node instead of the native Claude Code binary. The error is about how Claude Code was installed, so Priya can leave her Postgres and identity provider settings in `gateway.yaml` as they are.

To fix it, she installs Claude Code with one of the standalone install methods, rebuilds the container so the gateway runs from the native binary, and deploys it again.